**Q: I added a key to `managed-settings.json` on a Windows laptop for Claude Desktop on third-party (3P), and Claude Code acts like it isn't there. What could be shadowing it?**

Check the registry. If the machine has the `Settings` value under `HKLM\SOFTWARE\Policies\ClaudeCode` in addition to managed settings files, Claude Code by default ignores most keys in the files. The same happens on macOS when a configuration profile for Claude Code is installed alongside the files. In either case, put your key in the registry value or the profile instead of `managed-settings.json` or a `managed-settings.d` file. The exception is when the guide you are following rules out the profile or registry value.